Keeping a Claude Code session close to an organization's internal services, toolchains and security controls depends on where the session runs. Anthropic's option for this puts the session inside the organization's network, on infrastructure the organization itself owns. That option, which Anthropic announced as a public beta on Aug 6, 2026, is named self-hosted environments.